**Worked example: repair or total loss at Acme Insurance**

This example applies the settlement rules of Acme Insurance, the invented insurer in the desk_agent eval of Anthropic's latency cookbook. The claim figures are illustrative.

A parked car was struck by another vehicle. Step 9.3 of the manual classifies that as Collision, so the policy must carry Collision or the verdict is DENY, and the Collision deductible is the one applied later.

**Refinish (step 9.4).** Three refinish panels survive re-pricing. The allowance is 1.5 hours per panel plus 1.0 hour for blending, or 5.5 hours, so 7 billed hours fall to 5.5. At a payable rate of $50, labor is $275. Paint and materials, billed at $300, are held to $40 times 5.5 hours, or $220, well under the $450 limit that applies without an itemized invoice. Neither amount is depreciated. With $8,000 from other lines, the adjusted repair cost is $8,495.

**ACV (step 9.5).** ACV is the vehicle's value for the total loss test. A $12,000 market valuation gains $1,000, the most allowed, from $1,400 of unscheduled aftermarket equipment with receipts. It loses 50% of $800 in estimated prior unrepaired damage. ACV is $12,600, and that damage is not subtracted a second time.

**The test.** Suppose the figure for the state where the car is garaged is no higher than 75%, making the threshold $9,450. The repair cost times 1.10, the supplement reserve, is $9,344.50, with rental and salvage handling left out. That is below the threshold, so the vehicle amount is $8,495.

Had the adjusted repair cost been $8,600, the product would be $9,460, and a result at or above the threshold means a total loss. The vehicle amount would then be $12,600 plus sales tax on the ACV at the file's rate plus the title fee.